The head of growth at an online course platform needs his executives to agree to analytics work before any engineer spends time on it. Once they agree, someone also has to work out what the product consists of and where users get value from it.

The first two skills of the Product Tracking Skills plugin, in the Claude plugin marketplace, cover these needs in order. He starts with /product-tracking-business-case, the first step of the plugin's lifecycle, which generates a stakeholder-ready justification that he can bring to the executives. Next comes /product-tracking-model-product, which scans the codebase and maps the product's entities and value flows. Among the prompts that the plugin's listing suggests is "model this product for tracking".